# Acceptance test plan: verifying a model switch in Claude Managed Agents

Use these checks after moving an agent in Claude Managed Agents (beta) off a model that is being retired. The code uses the Python SDK, and parts differ on Amazon Bedrock.

**Check 1: the settings survived.** An update to a new model replaces the entire `model` value, so the settings you want to keep must be resent. With a previously retrieved `agent`:

```python
updated_agent = client.beta.agents.update(
    agent.id,
    version=agent.version,
    model={
        "id": "claude-opus-5-6",
        "effort": "medium",
        "inference_geo": "us",
    },
)

print(updated_agent.model)
```

Compare the printed value with your plan. Here `effort` and `inference_geo` are sample choices to alter or drop. If the agent should stay in fast mode and the new model supports it, `"speed": "fast"` has to be included.

**Check 2: pins name the new version.** Search session-creation code for pinned agent versions and confirm that each one was changed.

**Check 3: nothing references the retiring model.** After retirement, these requests return a 400 error:

- creating a session with an agent version whose model is retired
- the same request when the retired model is the advisor, the second model the agent consults
- creating a session with an agent that lists another agent using the retired model
- setting the retired model on an agent or in a session override

**Check 4: advice is still readable, if your code reads it.** Some advisor models deliver the full advice to the agent and only a placeholder to the client, and a new agent model might pair only with such an advisor. Look into how consultations work before either model is changed, then confirm what your client receives.